**Q: What's the least code I need to get an MCP server object going in Python before I start adding tools?**

On version 1 of the MCP Python SDK, two imports and one constructor call:

```python
from mcp.server.fastmcp import FastMCP
from pydantic import Field

mcp = FastMCP("DocumentMCP", log_level="ERROR")
```

This example names the server `"DocumentMCP"` and sets `log_level` to `"ERROR"`. The resulting `mcp` object is what you then use in the `@mcp.tool` decorator to define tools, and `Field` from pydantic is imported so that tool parameters can carry descriptions.

One warning applies: the first import fails on version 2 of the SDK, which renamed FastMCP. To run this snippet, keep the SDK below version 2, for instance with `uv add "mcp[cli]<2"`.